**Catching `APITimeoutError` (Anthropic Python SDK)**

`APITimeoutError` is raised by the Anthropic Python SDK when a request times out. Timeouts are among the errors that the SDK retries, so with default settings a timed-out request is retried twice. The class is a subclass of `APIConnectionError`.

```python
import anthropic

client = anthropic.Anthropic(timeout=20.0)

try:
    client.messages.create(
        max_tokens=1024,
        messages=[{"role": "user", "content": "Hello, Claude"}],
        model="claude-opus-5-6",
    )
except anthropic.APITimeoutError:
    print("The request timed out")
```